**Fan-out plus adversarial verification**

Fan-out plus adversarial verification is a pattern for Claude Code dynamic workflows, the orchestration scripts that Claude writes to coordinate subagents. The Claude Cookbook fact-check of a draft investor update uses it in four stages:

1. **Extract:** one agent reads the draft and pulls out the claims.
2. **Verify:** one agent per claim runs in parallel, reading the source files fresh in its own clean context.
3. **Skeptic:** a skeptic agent challenges verdicts before they are accepted.
4. **Report:** a final agent compiles a go/no-go report, which is returned as the workflow result.